**Use cases for the Claude API bash tool**

The bash tool (`bash_20250124`) lets Claude request shell commands that the developer's application runs in a persistent bash session. It suits four kinds of work:

- **Development workflows:** running build commands, tests, and development tools.
- **System automation:** running scripts, managing files, and automating tasks.
- **Data processing:** processing files, running analysis scripts, and managing datasets.
- **Environment setup:** installing packages and configuring environments.

In every case Claude chooses the command and the application executes it.